**What YouTrack needs for a connection to Claude**

Automatic OAuth client registration in YouTrack is the condition to check when planning to let Claude find and summarize YouTrack issues, create and update work, log time, or search knowledge base articles. That condition belongs to the YouTrack plugin in the Claude marketplace, the one with the tagline "Plan and track work in YouTrack," whose listing gives this registration as a requirement.